Mail.Send, Mail.ReadWrite and MailboxSettings.ReadWrite are the Microsoft Graph permissions that let Claude's Microsoft 365 connector send and organize email for work or school accounts. When an administrator revokes all three in Microsoft Entra, Claude is blocked from sending and forwarding email, working with drafts, and moving or labeling messages. It also can't change categories, inbox rules or automatic replies.